A chemistry homework checker needs Claude to run molar-mass calculations in a sandbox, so its developer wrote a preflight test that queries model metadata. The test reads a field with a promising name and is answering the wrong question.

The Models API on Claude Platform has two similar values:

- `capabilities.server_tools.code_execution.supported` tells whether a model accepts the code execution tool, which runs Bash commands and file operations in a sandboxed container.
- The top-level `capabilities.code_execution` tells whether code running in that tool can call the request's other tools, as in programmatic tool calling.

The preflight test should read the first value and leave the top-level one out of this check. Claude Haiku 4.5 shows why the questions differ: it supports the code execution tool, which is all the calculations need, yet programmatic tool calling isn't available on it.